**Sending a file with Claude's file transfers**

File transfers with connectors (beta) let Claude send a file to an app in four steps:

1. Connect the app from the connectors directory.
2. Drag in or attach a file, or tell Claude which file to send. A file that Claude made qualifies.
3. Tell Claude where the file goes, for example, "Put this in my Receipts folder."
4. If Claude asks for approval, check the file and the app before you allow it.